**Q: Besides hours saved, what other results were reported for Factory's Droids?**

Anthropic's case study on Factory reported a 3x reduction in code churn among the headline results for the Droids, Factory's Claude-powered autonomous systems for software development. It also said the Droids saved customers millions of dollars across each step of the software development lifecycle, without giving an exact dollar amount. Those two results sit alongside the time figures in the same case study: about 550,000 hours of development time saved across customers, by Factory's estimate, and a 20% reduction in development cycle time.